A `routes` block for the proxy of an MCP tunnel (research preview on Claude Platform) is a YAML map in which each name points at a URL. The compact form looks like this:

```yaml
routes: { name: http://host:port }
```

Writing the same entries as a YAML list is fatal: the proxy exits and reports `cannot unmarshal !!seq into map[string]string`.